Tomás manages the website of a bicycle repair shop and has a list of similar search phrases: fixing a flat, repairing a puncture, replacing an inner tube, choosing new tires. He cannot tell whether one article should answer them all or whether some deserve their own page.

Automations.app's Keyword Research Skills plugin for Claude includes a skill named `keyword-clustering` for that decision. Its marketplace description says it groups keyword variants by two signals: overlapping organic URLs, that is, the same unpaid results turning up for different queries, and user intent, what the searcher is after. The stated use is deciding which queries belong on one page and which need distinct pages. The grouping therefore rests on shared results and searcher goals, which gives Tomás a basis for planning his pages.